When a SPIRE workload's token exchange for the Claude API fails under Workload Identity Federation, the most frequent fault on the SPIRE side is an issuer disagreement. The URL registered with Anthropic as the federation issuer says one thing, while SPIRE Server is configured with another. Compare the registered URL, such as `https://oidc-discovery.prod.example.com`, with the server setting that determines `iss`, which is `jwt_issuer`.